**Pull request description: add Claude Tag lookups to the C# admin service**

*Purpose.* This change lets the service resolve Slack IDs to Claude Tag records through the Claude Tag API, a beta for Claude Enterprise organizations only.

*Flow.* Callers know only Slack's IDs, so each read has two stages. A filtered list call yields the API's ID, and a Get call then fetches the object: `slch_` IDs go to Get Slack Channel, `slws_` IDs to Get Slack Workspace.

*Parameter names.* Reviewers comparing this with our Java and PHP services should note the casing.

| API name | C# and Go | Java | PHP |
| --- | --- | --- | --- |
| `slack_workspace_id` | `SlackWorkspaceID` | `slackWorkspaceId` | `slackWorkspaceID` |
| `slack_channel_id` | `SlackChannelID` | `slackChannelId` | `slackChannelID` |
| `include_inherited` | `IncludeInherited` | `includeInherited` | `includeInherited` |

List Slack Workspaces is filtered by the workspace ID. List Slack Channels requires the workspace ID, so our helper rejects a channel lookup without one, and adds the channel ID to pinpoint a single channel.

*Mapping.* Both object kinds share the same fields: IDs, settings with their sources, and the times of setup and last change. The mapper branches on the JSON `type`. For `slack_channel`, the `slack` field holds `workspace_id` and `channel_id`. For `slack_workspace`, it holds `workspace_id` alone, so the channel column stays empty.

*Known limit.* The channel read doesn't set `IncludeInherited`, so it returns stored values, and an inherited setting arrives as `null`. The UI labels such cells "not stored on this channel". Showing whether Claude is on requires reading what applies in the channel, which a follow-up change will add.